Microsoft Foundry comes in two hosting options, and they differ in model support for mid-conversation system messages (`role: "system"` entries in a Messages API `messages` array). Microsoft Foundry (hosted on Anthropic) includes Claude Fable 5.2, Claude Fable 5.1, Claude Fable 5, Claude Mythos 5.2, Claude Mythos 5.1, Claude Mythos 5 and Claude Opus 5.6. None of those seven is on the list for Microsoft Foundry (hosted on Azure). Both options list Claude Opus 5.5, Claude Opus 5, Claude Opus 4.8, Claude Sonnet 5.6, Claude Sonnet 5.5 and Claude Haiku 5.5.